**Will I ever get more than one choice back when I call Claude through the OpenAI SDK?**

*My OpenAI code loops over `response.choices` to pick the best candidate. Does that still make sense against Claude?*

The loop runs exactly once. The Claude API's OpenAI SDK compatibility layer, which lets an official OpenAI SDK call Claude models, returns a `choices[]` array whose length is always 1. The request side matches: `n` must be exactly 1, and any other value gets a 400 error. In Python, read the first element:

```python
import os
from openai import OpenAI

client = OpenAI(
    api_key=os.environ.get("ANTHROPIC_API_KEY"),
    base_url="https://api.anthropic.com/v1/",
)
response = client.chat.completions.create(
    model="claude-opus-5-6",
    messages=[{"role": "user", "content": "Who are you?"}],
)
print(response.choices[0].message.content)
```